A hobbyist building a terminal chat with Claude on Vertex AI wants the reply to type itself out on screen. He has started writing a chain of checks to dig the words out of each piece of data that Claude sends. The Python SDK's simplified streaming interface makes that manual event parsing unnecessary, because it extracts just the text content:

```python
with client.messages.stream(
    model=model,
    max_tokens=1000,
    messages=messages
) as stream:
    for text in stream.text_stream:
        print(text, end="")
```

In this code, `client` is the SDK client, `model` is the model name and `messages` is the conversation list. The method is `client.messages.stream`, opened in a `with` block, and the call carries no `stream=True` argument. Each `text` value is a chunk of Claude's generated response, and `end=""` prints the chunks continuously without adding line breaks between them.